**The `com.anthropic.sdk.csharp*` trace source**

`com.anthropic.sdk.csharp*` is the source name for the OpenTelemetry spans of the Anthropic C# SDK, as introduced with native tracing in Anthropic.GoogleCloud 0.2.0 on 2026-10-14. A span is a record of one traced operation, and a tracer provider is the OpenTelemetry component in an application that is configured with the sources to collect spans from. Adding this source to the tracer provider was how an application got the SDK's spans. The name includes the trailing asterisk:

```
com.anthropic.sdk.csharp*
```